Three calls make up a chess club's C# program for annotating tournament games in bulk with Claude: one submits the job, one checks on it and one collects the annotations. The author put a plain `await` in front of all three, expecting the last to hand back a finished list.

The Message Batches methods in the Anthropic C# SDK are not all consumed the same way. `client.Messages.Batches.Create` and `client.Messages.Batches.Retrieve` are called with `await`, and each yields a batch object. `client.Messages.Batches.ResultsStreaming` is consumed one item at a time with `await foreach`:

```csharp
// await: one batch object
batch = await client.Messages.Batches.Retrieve(batch.ID);

// await foreach: one result item per iteration
await foreach (var item in client.Messages.Batches.ResultsStreaming(batch.ID))
{
    Console.WriteLine(item.CustomID);
}
```

The loop runs after `batch.ProcessingStatus` has reached `"ended"`. Items may come in any order, so `item.CustomID`, the label set on each request, connects an annotation to its game.